Before a storm, a snowplow contractor's dispatch assistant checks salt levels at two depots. Claude's script requests both, and the developer plans to send each answer separately with a short status note attached. Programmatic tool calling on the Claude API, where code in a code execution container (`code_execution_20260120` or later) calls the app's tools, expects something different.

All pending calls in a paused response are answered together in one user message, with one `tool_result` per call. That message may contain only `tool_result` blocks, so the status note has to go:

```json
{
  "role": "user",
  "content": [
    {"type": "tool_result", "tool_use_id": "toolu_abc123", "content": "[{\"depot\": \"North\", \"tons\": 40}]"},
    {"type": "tool_result", "tool_use_id": "toolu_def456", "content": "[{\"depot\": \"South\", \"tons\": 12}]"}
  ]
}
```

The dispatcher gathers both depot readings first, then sends this message as the last entry of the full conversation history.